**With in-app Entra ID sign-in, which Connection setting keeps Claude Code from storing refresh tokens? I figured I could just edit the scopes.**

No such setting exists for this sign-in type. When Claude Code signs in with the browser instead of the Entra broker using in-app Entra ID sign-in, the scopes are fixed and include `offline_access`, so Claude Code stores the refresh token that Entra returns. Nothing on the **Connection** page changes that. Fields for avoiding a refresh token exist for gateway, Amazon Bedrock proxy and in-app Workforce Identity sign-ins. To stop stored refresh tokens from working, revoke the developers' sessions in Entra, which also ends their other Microsoft sign-ins.